**Q: I review a lot of agreements where the real terms hide in attachments. Am I right that the Small Business plugin's contract-review skill gives headings like "Schedule" or "Exhibit" special attention?**

You are. The contract-review skill in Anthropic's Small Business plugin tells Claude that when a heading in a contract mentions "Schedule," "Exhibit," or "Appendix," it should do two things: flag it explicitly and ensure that it was read. The skill's gotchas file places this instruction in its guidance on large PDFs that get truncated mid-analysis. In the bad example there, only pages 1–10 of a 40-page agreement are read, while Schedules A–D, which start on page 28, hold the IP assignment and the liability cap.